**Checklist: moving a Claude Desktop fleet to a new bootstrap host**

This checklist is for macOS and Windows devices on which machine-wide device management sets `bootstrapUrl` to the organization's own bootstrap server, the HTTPS endpoint that returns each user's Claude Desktop configuration.

- **Expect a pause in app updates.** After `bootstrapUrl` points at another host, Claude Desktop gets no update until it applies a response from that server. Update checks depend on a response having been applied in the particular OS user account, so the first launch in each account has the same pause.
- **Plan for sign-ins.** Where the server asks for a sign-in, the user must complete it before a response can be applied. Signing out later doesn't halt update checks.
- **Brief the help desk.** During the pause, **Check for Updates…** displays a message starting with "Your organization’s settings haven’t loaded yet".
- **Keep an MDM package ready.** Users whose installed version can't sign in need a newer version delivered through MDM.
- **Match the timing path to the app version.** `relaunchEnforcementHours` is the window in which users can keep working before a required restart. In the nested `bootstrap-config-v2` format, the timing keys are `lifecycle.relaunchEnforcementHours` and `lifecycle.configRecheckIntervalMinutes`. Releases earlier than 1.46388.1 ignore the `lifecycle` path and look for the window at `bootstrap.relaunchEnforcementHours`. Move the value when the fleet updates. A server that uses the flat format needs no rename, since that key name is unchanged.

For a fleet on 1.46388.1 or later, the nested response carries a 24-hour window like this:

```json
{
  "lifecycle": {
    "relaunchEnforcementHours": 24
  }
}
```